**The item Claude Duet ordered for me showed up damaged. Do I ask Anthropic or Stripe for the refund?**

Neither one. Contact the store. For a purchase that Claude Duet paid for with Link, Stripe's digital wallet, the store is the place to go for damaged or incorrect products and product refunds, and also for order status, delivery, cancellations, and returns. Link Support covers payment-side trouble such as duplicate or incorrect payment amounts, and Anthropic's Support team handles cases where Claude Duet selected a different product, store, quantity, or option than you requested. Link is available in Claude Duet, a research preview for Pro and Max plans in the US with a US payment method.